A developer at an invoicing startup just deployed a change that tags Claude requests by customer. Before lunch, he wants to look at one real request and confirm that the tag came through, without writing any reporting code.

The tag is a user profile ID, the `uprof_` value that attributes a request to one end customer. On the Claude API, the Logs page in the Claude Console, at https://platform.claude.com/messages/logs, offers this spot check. He opens a request, and if it carried an ID, the page displays it as **User profile**.

Coverage has limits. The page lists Messages API requests from the last 30 days. It doesn't list batch, Claude Code, Claude Agent SDK, or Claude Managed Agents requests. If the startup also processes invoices with Message Batches, those requests won't appear there and need a different check.